**Q: Surely the newest Claude models handle the longest batch outputs? I was going to move our 250,000-token jobs to Claude Sonnet 5.6.**

Don't move them. On both Claude Sonnet 5.6 and Claude Opus 5.6, a Message Batches API request for more than 128,000 output tokens fails, and sending the `output-300k-2026-03-24` beta header doesn't change that. That header enables extended output, a batch-only beta that raises the `max_tokens` cap to 300,000 on models that have a batches ceiling in the output limits table.

The failure can also show up late: you might not see the error until the batch ends, so a successful submission proves little. Keep jobs above 128,000 tokens on a model with a batches ceiling, such as Claude Opus 5.5.